The Playground plugin, from Anthropic's claude-plugins-official GitHub repository, is installed by adding it to the Claude Code configuration. Doing so enables the playground skill. The plugin creates interactive HTML playgrounds, which are self-contained single-file explorers with controls, a live preview, and a prompt that the user can copy out.